Callers of Rafael's property listings tool receive twenty flats and cannot tell whether more exist or where the next batch begins. He needs the response itself to say so.

The pagination pattern in the Node/TypeScript guide of the mcp-builder skill (anthropics/skills) answers this. The guide is for MCP servers that already depend on v1 of `@modelcontextprotocol/sdk`, not for new ones. A list response carries six fields: `total`, `count`, `offset`, `items`, `has_more` and `next_offset`.

```typescript
const response = {
  total: data.total,
  count: data.items.length,
  offset: params.offset,
  items: data.items,
  has_more: data.total > params.offset + data.items.length,
  next_offset: data.total > params.offset + data.items.length
    ? params.offset + data.items.length
    : undefined
};
```

`has_more` is true when `total` exceeds `offset + items.length`. In that case `next_offset` equals `offset + items.length`; otherwise it is `undefined`. With 45 flats, an offset of 20 and 20 items, `has_more` is true and `next_offset` is 40.